# Briefing for engineering managers: where per-person Claude Code cost comes from

**The short answer.** The cost endpoint of the Usage and Cost Analytics API (beta), `GET /v1/organizations/analytics/cost`, gives Claude Code cost per user when called with `products[]=claude_code&group_by[]=actor`. An actor is the identity that made a request.

**If you run a Claude Console organization,** there's a second route. The Claude Code Analytics API reports each user's Claude Code activity and estimated cost.

**If you run Claude Enterprise,** your team may already call `user_cost_report`, `user_usage_report`, `cost_report` or `usage_report` under `/v1/organizations/analytics/`. Those four are legacy and still supported; `/analytics/usage` and `/analytics/cost` are the newer alternative. One motive to switch is grouping by `actor` or `actor_type` alongside other dimensions, on usage as well as cost. This Python SDK call sets each user's September cost side by side across products:

```python
import anthropic

client = anthropic.Anthropic()

rows = client.beta.organization.analytics.cost.list(
    starting_at="2026-09-01T00:00:00Z",
    ending_at="2026-10-01T00:00:00Z",
    actor_types=["user_actor"],
    group_by=["actor", "product"],
    limit=100,
)
```

**If your company has both organization types,** ask the team to build on the newer endpoints. A single integration then serves Claude Enterprise and Claude Console organizations, which building on the legacy Enterprise reports doesn't provide.

**If the next question is "which project?",** the newer endpoints report usage and cost by claude.ai project and project tag. That breakdown depends on the Claude Enterprise organization having access to project tags.